A travel company runs an itinerary planner and a support-ticket tagger on Claude Platform, each in its own workspace, and Anthropic stores no prompts or responses for either. The developer wants the company's own encryption key for the planner alone and worries that this would change how the tagger's data is handled.

The organization is on legacy zero data retention (Legacy ZDR), and the change can be limited to one workspace. A Legacy ZDR organization on Claude Platform can use customer-managed encryption keys (CMEK) in a workspace that it switches to Standard data retention (30 days). Its other workspaces keep Legacy ZDR.

So the developer switches the planner's workspace, attaches the key there and leaves the tagger's workspace alone. After the key is attached, data retention can't be turned off for the planner's workspace.